After cutting a third of a Claude API prompt, a developer finds that a grant-proposal drafting tool finishes barely sooner. The tool shows nothing until the whole draft is complete, and that explains the result. When the wait that matters is the whole task, most of the time usually goes to writing output, so a shorter prompt mostly saves cost.

Trimming the prompt counts as a latency lever when the important wait is the first token, as in a chat window where someone watches for the reply to start. Uncached input tokens add to time to first token on each call that sends them. Before trimming for speed, the developer should decide which wait users feel. For the full-draft wait, output tokens are the area to examine, with an eval confirming that proposals keep their quality.